A developer who already has a `.csproj` and wants to use the Anthropic C# SDK for the Claude API should begin `Program.cs` with ordinary `using` lines and continue with top-level statements. Script-style header lines break that build. The two to leave out are shown below; both are .NET file-based-app syntax, and compiling either through the existing project produces `CS1024: Preprocessor directive expected`. The package reference comes from running `dotnet add package Anthropic` in the project.

```text
#!/usr/bin/env dotnet
#:package Anthropic@*
```